Before writing any application code, Petr, a freelance developer helping a bakery wholesaler, wants a one-off terminal check of what the client's agent has saved. He has an Anthropic API key and the ID of the store.

A single curl request to List Memories covers it. This beta endpoint of the Claude API lists the memories, or text documents, in one memory store. Petr sets `MEMORY_STORE_ID` to the `memstore_...` ID and `ANTHROPIC_API_KEY` to his key, then runs:

```bash
curl https://api.anthropic.com/v1/memory_stores/$MEMORY_STORE_ID/memories \
    -H 'anthropic-version: 2026-10-21' \
    -H 'anthropic-beta: agent-memory-2026-07-22' \
    -H "Authorization: Bearer $ANTHROPIC_API_KEY"
```

The request sends version `2026-10-21`, the beta value `agent-memory-2026-07-22` and the key as a bearer token. With no query parameters, the first page covers up to 20 items from the whole store, each memory with `content` set to `null`.